Resending an identical request with an unchanged output limit is the wrong reaction to a truncated reply on the Claude API. The model never sees that limit, and a reply that reaches it ends mid-thought. A harness should record the attempt as failed and not retry at the same cap. The signal to check for is `stop_reason: "max_tokens"`, which shows that the response ran into the request's `max_tokens` value.